**Transcripts depend on the Compliance API**

Transcripts are readable records that let your team review requests sent to a workspace using Enterprise Frontier Safeguards (EFS), a beta on Claude Platform. They exist only for requests made while the Compliance API is on. Anything sent while it is off gets no Transcript, which leaves your team unable to review that request later. Verify the Compliance API's state before the first request, and keep it on.